**Q: My FastMCP tool returns the upload request as a dict, exactly like the spec shows, yet Claude never sends the file. FastMCP just passes dicts through, right?**

Not in this case. `FastMCP` in `fastmcp` 4.0.10 takes an upload request that a tool returns as a dictionary and turns it into an ordinary result. `MCPServer` in `mcp` 2.3.0 does the same. An upload request is the `input_required` result that tells Claude where to send the bytes, and once it becomes an ordinary result, Claude sends no file.

To receive uploads in Python through the experimental MCP File Uploads and Downloads extension (`io.modelcontextprotocol/files`), switch to the low-level class, which Anthropic's sample ran on `mcp` 2.3.0:

```python
from mcp.server.lowlevel import Server
```